Shared AWS accounts are supported for customer-owned storage in Enterprise Frontier Safeguards (EFS), Anthropic's beta Zero Data Retention offering for Claude. Several Anthropic organizations can keep their buckets in one account under these rules:

- Each organization has a bucket of its own.
- Each organization's bucket has its own KMS key.
- Using a bucket ties it to one organization.

Customer-owned storage here means a bucket in your cloud account to which EFS writes safety data.